When three or fewer rooms remain, a dated search result in the travel demo of Anthropic's anthropics/commerce-agents repository includes `units_left_for_dates`. Such a result is a quote: it also has a `date_flex` rate strip and, for refundable items, `free_cancellation_until`. The `travel_date` filter counts as availability, and adding a stay with `add_to_cart` for the first time books the itinerary's planned nights, known as the `TripPlan`. All of this is the work of `MockTravel`, the `StorefrontBackend` in `api/mock_travel.py`.